A warning that the chosen environment blocks MCP servers can appear while you create a Claude Managed Agents session with an MCP tunnel (Claude Platform, research preview). The recommended fix keeps the **Allow MCP servers** checkbox unchecked and admits the server's host instead. Take that host, for example `wiki.abcd1234.tunnel.anthropic.com`, from the server card's **Resolves to** line in the Claude Console. Then click **Edit environment**, enter it under **Networking** in **Allowed hosts**, and save.